# How to review a path B geometry estimate

Path B of the geometry estimate contract, part of the claude-for-manufacturing plugin in Anthropic's claude-plugins-official repository, applies when a different prior part's model is adapted and saved as a new model. The estimator reviews the estimate at Gate 3, after which the `quote-build` skill derives hours. The contract's sample reads:

```yaml
geometry_path: B
model:
  origin: adapted_from_prior
  base_model_ref: "fusion://Fairview/parts/PN-4402-A v7 (version read again after the run: v7)"
  document_ref: "fusion://Fairview/estimates/EH-RFQ-0930_L1_PN-4402-C_R1"
questions_for_estimator:
  - "Adapted from PN-4402-A v7: flange_length 2.000 -> 2.394 in (drawing p1, view A, zone B2). Prior model untouched. Confirm."
```

1. **Read `base_model_ref`.** It should name the model that was adapted. If `origin` is `adapted_from_prior` and this field is null, `quote-build` blocks rung 3 (hours derived from the model) for the line, because an adaptation with no stated base cannot be checked.
2. **Look at the version note.** The sample shows PN-4402-A at v7, read again after the run and still v7.
3. **Answer the question.** Here the flange length changed from 2.000 to 2.394 in, with a drawing location cited, and the prior model is reported as untouched.
4. **Rule on inferred datums.** A datum whose `basis` is `inferred` proceeds once `approval.status` is `confirmed`, as that status means the estimator ruled on it at Gate 3.
5. **Set the status.** Choosing `declined` blocks rung 3 for the line, and the hours ladder in `quote-build` runs without it.